Among five authentication types for a Claude connector listing, two combinations with a URL option fail. If each user enters their own URL under a URL pattern, Anthropic-held client credentials (`oauth_anthropic_creds`) won't work, although they suit Universal URL and Multiple URLs. If users pick from a fixed list under Multiple URLs, `custom_connection`, where details are entered at connection time, won't work, although it suits Universal URL and URL pattern. The types that fit all three URL options are Dynamic Client Registration (`oauth_dcr`), Client ID Metadata Document (`oauth_cimd`) and no authentication (`none`). The developer selects the URL option and the type separately.